Six parts of the usage data get Claude's attention before it writes a Claude Code usage report: `overall`, `by_project`, `by_subagent_type`, `by_skill`, `cache_breaks` and `top_prompts`. Claude is asked to skim them after the analyzer script has run and before the report file is created. All six sit in one JSON file, which the session-report skill in Anthropic's `claude-plugins-official` repository writes to and reads from at `/tmp/session-report.json`.